**The "Delete" option for Claude Cowork tasks**

The "Delete" option removes a Claude Cowork task, and you can use it at any time. There are two routes: click "⋮" next to the task, or select tasks from your Tasks list and click the trash icon. The task disappears from your task history immediately. Deletion from Anthropic's backend storage systems follows within 30 days, in accordance with Anthropic's data retention periods.